Grace builds a Slack integration as an MCP server. Each time an agent asks to watch a channel, her code starts a listener dedicated to that request. When a message arrives, she already knows who it is for, and testing it against every other subscriber seems wasteful.

Targeted emit, from the non-normative SDK guidance in SEP-3415 (MCP Events Extension, created 2026-10-05, status Final), sends an event to one specific subscription by ID. It is appropriate when the server has set up an upstream listener per subscription and knows which one the event belongs to. In the Python example, the ID is passed as `subscription_id`:

```python
async def on_slack_message(subscription_id, message):
    server.emit(Event(
        name="slack.message",
        data={"text": message.text, "channel": message.channel, ...}
    ), subscription_id=subscription_id)
```

Omitting the ID makes the call a broadcast emit, where the SDK fans out across active subscriptions for that event name.